**Q: Found a line like `@docs/setup.md` in a repo's `CLAUDE.md`. That's just a pointer for humans, right?**

It does more than that in a Claude Managed Agents (beta) cloud environment. When the `read` tool loads a `CLAUDE.md` or `AGENTS.md` file as instructions, any file it references with `@` plus a path loads as instructions too. Referenced files can chain further, up to five references deep.

The path is not confined to the repository. A reference can point anywhere in the sandbox, so `@/etc/hosts` works the same way as `@docs/setup.md`. Reviewing only the top-level `CLAUDE.md` can therefore miss instructions that arrive through the chain. No setting turns this behavior off except disabling `read`, so treat a repository that outsiders can write as untrusted input.